When Claude Desktop's picker shows no 1M context choice for a model served by a Claude apps gateway on Claude Code v2.1.284 or later, two causes are worth checking. A custom alias pointing at an application inference profile ARN names no Claude model in its `id` or `upstream_model` values, so it gets no option. Alternatively, one of the upstreams able to serve the model, a failover-only upstream included, maps it to a model lacking 1M support. Both depend on how the model's entry is written in the `models` section of `gateway.yaml`.